**Q: I assumed AWS Bedrock looks at my prompt and decides which Claude model answers it. Isn't that how it works?**

In the typical chat flow with Claude on AWS Bedrock (Amazon Bedrock), your application makes that choice. Each request that your server sends through the Bedrock client includes a model ID next to the user message, and the model ID selects the model that processes the request and generates the text. A request whose model ID refers to Claude Haiku is handled by Claude Haiku, and one whose model ID refers to Claude Sonnet is handled by Claude Sonnet. AWS Bedrock then sends the chosen model's output back to your server.